`CLAUDE_CODE_DISABLE_ULTRATHINK` and `CLAUDE_CODE_SUBAGENT_EFFORT` are environment variables added in Claude Code 2.1.316. The first turns the `ultrathink` keyword off. The second sets the effort level subagents run at when nothing else names one, in place of inheriting the session's level. In the VS Code extension, 2.1.316 also changed `ultrathink` to run its turn at `xhigh` effort and to show in a rainbow in the chat box, as in the terminal.